**I added `agent.thinking` to `event_deltas` hoping to show the agent's reasoning live in Managed Agents. I get a start event and then no text. Where's the content?**

There is none to read. In Claude Managed Agents, a live preview of `agent.thinking` consists of the `event_start` alone, which means that thinking has started. No `event_delta` events come after it, unlike a preview of `agent.message`, where deltas carry incremental text.

Waiting for the final event will not help. The buffered `agent.thinking` that concludes the preview holds no thinking content either, because the event is purely a progress signal. It suits something like a "thinking" indicator that your UI switches on at the `event_start`. For text to display as it is generated, preview `agent.message`.